A team that reaches Claude through Amazon Bedrock's `bedrock-mantle` endpoint should import `AnthropicBedrockMantle` from the Anthropic Python SDK. A team that uses the `InvokeModel` API on the `bedrock-runtime` endpoint should import `AnthropicBedrock` instead. The install step gives no hint about which to pick, since the `anthropic[bedrock]` extra is the same in either case, so identify the endpoint first and let it settle the class.

```python
from anthropic import AnthropicBedrockMantle  # for bedrock-mantle
```